HIPAA eligibility is one of the data handling statuses listed for Claude Managed Agents (beta), and the status is "not eligible." It applies to all Managed Agents sub-features. The agent toolset, the group of built-in tools that includes `bash`, `read`, `write`, `edit`, `glob`, `grep`, `web_fetch` and `web_search`, is one of those sub-features and is therefore not eligible for HIPAA.